The Learning Commons Knowledge Graph does not provide explicit prerequisite mappings for social studies standards, unlike math, according to the social studies reference of Anthropic's `k12-lesson-differentiation` skill. Rule R3 of that reference therefore relies on two stable default prerequisites that apply to nearly every social studies lesson. One is content vocabulary, and the other is sourcing as a taught routine.